**Treating thinking text as a message to the user**

An agent loop on the Claude API can print the text of a `thinking` block as a status line and record that Claude was not silent on that step. In Python the check looks like this:

```python
case "thinking" if block.thinking:
    print(f"[update] {block.thinking}")
    spoke = True
```

The branch never fires when thinking `display` is `"omitted"`, since that value leaves each block empty, and the tally of silent steps ends up incorrect. The value that makes the check work is `"updates"` (beta header `thinking-display-updates-2026-08-18`), under which any `thinking` block containing text is a progress update.